**Bash execution edge cases in the command-development testing guide**

The plugin-dev command-development testing guide (`testing-strategies.md` in anthropics/claude-plugins-official) covers edge cases for bash execution, the feature in which a Claude Code slash command runs a shell command written as an exclamation mark followed by the command in backticks. It recommends trying three commands that might fail and three whose output is special, either empty or very large.

```markdown
# Commands that might fail
!`exit 1`
!`false`
!`command-that-does-not-exist`

# Commands with special output
!`echo ""`
!`cat /dev/null`
!`yes | head -n 1000000`
```